**Q: I'm new to the email agent in claude-agent-sdk-demos. Am I limited to the example dashboards, or could I add my own kind of data and view?**

You can add your own. The email agent's UI State and Components Specification in anthropics/claude-agent-sdk-demos lists extensibility as a benefit: users can add new state types and components easily. A state type is declared with this TypeScript shape:

```typescript
interface UIStateTemplate<T = unknown> {
  id: string;
  name: string;
  description?: string;
  initialState: T;
}
```

Composability is listed as a benefit too, meaning that actions, listeners and components work together. The email thread visualizer example shows this: a listener builds thread relationships, components draw a thread graph and a participant network, and actions archive or mute a thread.